A production-ready API that follows Node.js and REST best practices, with emphasis on security, maintainability and comprehensive testing, is the closing request of one example prompt for Claude Code. Just before it come five standards for the code: an ESLint configuration, proper error handling, comprehensive logging, clear comments and documentation, and a Git-ready project with a proper `.gitignore` file. Both the standards and the closing request belong to the sample user-management REST API prompt in Anthropic's guide "Scaling agentic coding across your organization".